**Event Subscription for RTMS in a Zoom General App**

Event Subscription is the Zoom Marketplace setting that points RTMS webhooks at an endpoint. RTMS events tell an app when a stream for a meeting or webinar is ready and when it ends. The RTMS webhooks reference in the partner-built Zoom plugin (anthropics/knowledge-work-plugins) gives these steps for a General App:

1. Open the app settings.
2. Go to **Features** → **Access**.
3. Enable Event Subscription.
4. Click **Add Event Subscription**.
5. Enter the webhook endpoint URL.
6. Search "rtms" and select the events.
7. Click **Done**, then **Save**.